If custom labels never appear on spans from Claude for Excel, PowerPoint, Word, or Outlook, check how users sign in. With a Claude account sign-in, collector settings come from the Claude admin console, and members signing in through the Enterprise Admin Console get theirs from that console. The Claude for M365 add-in then disregards the labeling key. That key is `otlp_resource_attributes`, and an administrator supplies it in the manifest, as an ID token claim, or in the response of a bootstrap endpoint.